Three items sit on the roadmap for a solar installer's internal assistant: estimate a job from the company's own panel catalog, edit template files on the office server, and check the web for utility rebate news. The developer assumes one mechanism should cover all of them.

Claude Platform has three tool approaches, and each job maps to a different one. Estimates draw on proprietary data and custom business logic, so they call for a user-defined client tool, whose schema and code the developer writes. File editing is a standard dev operation, like bash or desktop and browser control, so the Anthropic-schema `text_editor` tool fits: Anthropic publishes the schema and the application executes the calls. Rebate lookups suit `web_search`, a server-executed tool that Anthropic runs, as it does `web_fetch` and the `code_execution` sandbox.